A support team that routes tickets with Claude may want to know whether the explanations accompanying its routing decisions are good and relevant. One approach is to have human raters grade those explanations, for instance from 1 to 5, and average the results. An average of at least 4 meets the goal. This human-rated measure of Claude's routing explanations is the explainability score.